**What Claude Code calls its non-fullscreen renderer**

Anyone who wants Claude Code's terminal interface without fullscreen has two ways to name that renderer with the `/tui` command. The older one, `/tui default`, kept working after the November 17, 2026 release. That release, version 2.1.327, gave the non-fullscreen renderer its new name, which is typed as `/tui classic`.

```
/tui classic
```